**I've always treated "session went idle" as the signal that it's my turn. Still true once async tools are enabled?**

No. With async tools in Claude Managed Agents (beta), the agent keeps working while its tool calls are open, so the session stays `running` for as long as other work continues. A `session.status_idle` event might never come for a given call, and the same goes for a webhook. A client that waits for either one can leave the call unanswered.

Your signal is the call's own event. Keep an event stream open and act when `agent.custom_tool_use` arrives, or when any tool call event arrives with `evaluated_permission` set to `ask`. Idle events can still show up and may list a call that you already started, so run each call only once.